`TracerProvider`, the class exported by `@opentelemetry/sdk-trace`, leaves one part of OpenTelemetry setup undone: it installs no propagator. This matters for the Anthropic TypeScript SDK, which relies on the registered propagator to send the `traceparent` and `baggage` headers. The application fills the gap with a separate call to `propagation.setGlobalPropagator(...)` from `@opentelemetry/api`.

```typescript
trace.setGlobalTracerProvider(provider); // no propagator yet
propagation.setGlobalPropagator(
  new CompositePropagator({
    propagators: [new W3CTraceContextPropagator(), new W3CBaggagePropagator()],
  }),
);
```

The three propagator classes are imported from `@opentelemetry/core`.